**Updates in the Zoom Phone API use PATCH, so the operation for changing a device's provision template is a PATCH too, correct?**

No, that operation uses PUT, and it has its own path. The Zoom Phone API updates a device's provision template with `PUT /phone/devices/{deviceId}/provision_templates`, operation ID `updateProvisionTemplateToDevice`. PATCH is the method for updating the device itself, at `/phone/devices/{deviceId}` (`updateADevice`).

```
PUT   /phone/devices/{deviceId}/provision_templates
PATCH /phone/devices/{deviceId}
```

Both appear under the Phone Devices tag in the Phone reference of the Zoom plugin, which lives at `partner-built/zoom-plugin` in Anthropic's knowledge-work-plugins repository. That reference mirrors Zoom's official API Hub OpenAPI document and gives `https://api.zoom.us/v2` as the base URL.